**Posting and replying to comments in the Linear GraphQL API**

*Q: My bot needs to comment on Linear issues, and sometimes answer inside an existing thread. Which calls do that, and can I format the text?*

`commentCreate` handles both cases. Its input takes `issueId`, `body` and `parentId`. The `body` is Markdown, so formatting is written in Markdown syntax, and `parentId` is what makes the comment a threaded reply. The linear-api skill's reference in the anthropics/claude-tag-plugins repository lists two more mutations for later changes: `commentUpdate` edits a comment's body and `commentDelete` deletes the comment.

```
commentCreate(input: {issueId, body, parentId})
commentUpdate(id, input: {body})
commentDelete(id)
```